# How to sequence the first setup of a self-hosted Claude Managed Agents server

Several steps in bringing up a self-hosted Claude Managed Agents server depend on earlier ones. This order avoids refused requests.

1. **Turn on server settings first.** MCP servers, Git repositories, web tools, environment variable credentials, and the Files API are all off after installation. Set up the ones your application uses before you create its agents. Skipping this blocks saving an agent that names an MCP server, creating an `environment_variable` credential, and creating a session with a `github_repository` resource.

2. **Confirm web tools deliberately.** A missing web tools setup can go unnoticed: default-toolset agents run without web tools and report no error. The visible failure is a refused save for an agent that names a web tool and leaves it on.

3. **Replace Anthropic-signed grants.** If the application used workload authorization grants that Anthropic signs, have your server sign a token for each agent. A self-hosted server is its own token issuer, and those grants are unavailable.

4. **Create resources again.** The server's database starts empty, with no import from the hosted service for resources or past sessions. Recreate agents, skills, vault credentials, and memory stores, then put the new IDs in your client. Review them in the console on your server, since the Claude Console won't list them.

5. **Repoint workers.** Workers that already run self-hosted sandboxes with the hosted service can be reused. Reconfigure them to point at your server.

6. **Set forwarded metadata at creation.** If your server forwards metadata keys to get short-lived gateway tokens, include those keys when you create each session. Adding, changing, or removing one in a later update returns a `400` error.